**Q: Any customer example for Anthropic's prompt generator?**

Anthropic's May 20, 2024 announcement of the feature, which has Claude write prompt templates in the Anthropic Console, spotlighted ZoomInfo. ZoomInfo is a go-to-market platform that uses Claude to make actionable recommendations for its customers. According to Anthropic, ZoomInfo's use of prompt generation helped significantly reduce the time it took to build an MVP (minimum viable product) of its RAG (retrieval-augmented generation) application. Anthropic also said that output quality improved alongside the shorter build time.